Outside Claude Code, a developer can still give Claude Anthropic's reference material for the Messages API and Claude Managed Agents (beta), provided the environment supports Agent Skills. The place to get it is github.com/anthropics/skills, the open-source Anthropic skills repository. Inside Claude Code that step is unnecessary, since the material arrives bundled. In both cases the skill to look for is `claude-api`.